`pluginRedirects` is a managed setting in Claude Code that moves people from a plugin to a vetted copy of it. The copy lives in a marketplace that the organization manages. The move keeps the plugin's enabled state and its non-secret options. Anthropic shipped the setting for admins the week of December 14–18, 2026.